**My stream state machine uses one code path for all of Claude's reasoning blocks. Does `redacted_thinking` fit it?**

It needs its own branch. An ordinary `thinking` block on the Claude API starts empty and gets built up from `thinking_delta` events and one `signature_delta`. A `redacted_thinking` block, which holds encrypted data for reasoning redacted for safety, is delivered complete in `content_block_start`. Save it at that event.

One more thing may come after it: an estimated token count. That count is in beta, enabled by the `thinking-token-count-2026-05-13` beta header, and appears as an `estimated_tokens` field on `thinking_delta` events. Because a redacted block has no text field, your branch should accept those events without trying to append text.